File checks are a feature of Inference hooks, and they entered beta for Claude Enterprise organizations on December 4, 2026. With file checks, an organization's AI security server gets to allow or deny some of the files that members upload on claude.ai. The decision happens before the file is stored. The feature covers some uploaded files, so an organization should not assume that every claude.ai upload passes through the check.